**What does `"budget": null` do to a Claude Managed Agents session? Undoable?**

It removes the session's spend cap entirely, and it cannot be undone. The request, under the `managed-agents-2026-04-01` beta, is:

```bash
curl -X POST https://api.anthropic.com/v1/sessions/$SESSION_ID \
  -H "Content-Type: application/json" \
  -H "x-api-key: $ANTHROPIC_API_KEY" \
  -H "anthropic-version: 2026-10-21" \
  -H "anthropic-beta: managed-agents-2026-04-01" \
  -d '{ "budget": null }'
```

Removal is one-way: after the budget is gone, that session can never have one re-added. If all you need is more headroom, change the cap instead by posting `{"budget": {"type": "limit", "max_list_cost": {"amount": "4000", "currency": "USD"}}}` to the same URL. That sets $40.00 (the amount is in cents), must exceed the list cost already consumed, and leaves a limit in place.